A team lead at a fintech startup has several trace collectors registered with the Claude API. To tell them apart, he keeps a sticky note matching each `tdst_...` ID to its purpose, and new teammates keep asking which one is staging.

A label can live on the registration itself. A telemetry destination, the OpenTelemetry endpoint created with `POST /v1/organizations/telemetry_destinations`, accepts an optional `display_name`: a human-readable name of 1 to 255 characters.

```json
{
  "endpoint_url": "https://gateway.example.com",
  "workspaces": {"type": "all"},
  "display_name": "Staging collector"
}
```

The parameter takes a string or `null`, and it can be left out, since only `endpoint_url` and `workspaces` are required. An empty string falls below the one-character minimum, so a script with no name to give should omit the field or send `null`.